**Automatic caching with a unique prompt tail**

Automatic caching (top-level `cache_control` on the Claude API) is the wrong tool when a prompt ends in content unique to each request, such as retrieved rows, per-request context or a one-off question. Its breakpoint lands after that unique tail. Every request then pays the cache write premium on bytes that no later request reads back, which is a pure surcharge. An explicit `cache_control` marker at the end of the shared portion avoids the cost.

```json
"content": [
  {"type": "text", "text": "<shared instructions and examples>", "cache_control": {"type": "ephemeral"}},
  {"type": "text", "text": "<one-off question>"}
]
```